**Worked example: weighing luxury hotel rates with the FlyBest Hotels plugin**

Suppose a couple planning a trip wants to stay at a luxury hotel and has four questions. Each can be matched to what the Claude marketplace listing on claude.com says about the plugin FlyBest Hotels — AI Travel Booking.

*Which rates can they see?* The listing says that the plugin compares live rates of two types at luxury hotels, the public ones and the travel advisor ones. The couple could therefore look at both types before choosing.

*What else feeds the decision?* Totals and cancellation terms are part of the comparison, according to the listing. If their dates might change, the couple would read the cancellation terms along with the totals.

*Are there extras?* The listing uses the term Advisor Exclusive Benefits and offers a hotel credit and breakfast for two as examples. For two travelers, a breakfast benefit is something to weigh next to the total.

*Does the plugin stop at comparison, and does it charge?* Its listing opens with "Search and book hotels for your trip," so booking is part of its stated function as well as searching. On price, the listing states that FlyBest Hotels — AI Travel Booking is free to use.

By the listing's account, then, the couple can use this one Claude marketplace plugin to search for hotels, compare live public and advisor rates, check terms and benefits, and book a stay.